How long a hung MCP call lasts on a self-hosted Claude Managed Agents (beta) worker depends on the SDK language, assuming no timeout is set on the MCP client. A TypeScript worker gets its error tool result in about a minute, through the MCP SDK's default request timeout. A Go or Python worker waits 325 seconds, until the worker's tool call limit is reached. Each of these limits is that SDK's backstop for calls to a wrapped MCP server.